**Locating the embedding after scArches query mapping**

The `obsm` key to look under after mapping depends on which kind of reference model was used: `X_scANVI` when `model_type` is "scanvi", and `X_scVI` otherwise. Neighbors and a UMAP have already been computed from that embedding by the time the mapped AnnData is returned:

```python
rep_key = "X_scANVI" if model_type == "scanvi" else "X_scVI"
adata_query.obsm[rep_key] = query_model.get_latent_representation()
sc.pp.neighbors(adata_query, use_rep=rep_key)
sc.tl.umap(adata_query)
```

This logic belongs to the pipeline that the scvi-tools skill of Anthropic's bio-research plugin defines for scArches (single-cell architecture surgery), the function `map_query_to_reference`.